An app developer at a credit union maintains a Zoom Virtual Agent integration in which tapping a link works in one release and acts differently in another. The links go through an older command called `openURL`.

According to the Virtual Agent troubleshooting guide in the Zoom plugin, part of Anthropic's knowledge-work-plugins repository, this is deprecated URL command usage. The symptom it lists is that the legacy `openURL` command path behaves unpredictably across versions, which matches what he sees.

The guide's fix is to open URLs with DOM links, meaning ordinary links in the page marked `target="_blank"`, or with `window.open`, together with explicit native navigation handlers. He replaces each `openURL` use with one of those two web mechanisms and writes handlers in the native app that deal with the navigation explicitly.